**Q: If I leave Artifacts off in a custom role on our Claude Enterprise plan, are those people locked out of artifacts completely? Our reviewers only need to look at what engineers publish.**

They keep partial access. In a Claude Enterprise custom role (a set of permissions assigned to groups), the Artifacts capability lets members create and publish artifacts from Claude Code and Cowork and share them within the organization. Members without it can still open artifacts shared with them, comment on them, and change their data, up to Contributor access. They can't create, edit, publish, or share artifacts. Leaving it off suits your reviewers, provided their member role is set to "Custom" and none of their other custom roles grants Artifacts.